`~~knowledge base` is the placeholder for a knowledge base connector in the `/research-synthesis` skill, part of Anthropic's Design plugin (repository anthropics/knowledge-work-plugins). If a knowledge base is connected, the skill tells Claude to search for prior research studies and findings to compare against. It further tells Claude to publish the synthesis to the user's research repository.